**Q: How does the Claude Office add-in pass the token to my gateway? Ours is built in-house and I honestly don't know which header it wants.**

By default the add-in sends `x-api-key: <token>`, which LiteLLM, Portkey and Kong accept out of the box. Custom and enterprise gateways commonly expect `Authorization: Bearer <token>` instead, and for those you set:

```
gateway_auth_header=authorization
```

Since you're unsure, run the smoke test in Step 6 of the claude-for-msft-365-install setup wizard with `x-api-key` first. If you get a 401 and your gateway logs show "no Authorization header", the gateway wants the bearer scheme and you need `authorization`.